Sending a reply and working with ticket conversations in Zoho Desk from Claude is covered by a group of four MCP tools:

```
sendReply
getThreads
getThread
getTicketConversations
```

One of them sends replies, and the remaining three get threads or conversations. The group is part of the tool list of the Zoho Desk plugin, found in the Claude marketplace.